**Restriction messages for connector tools don't name the layer (Claude Enterprise)**

The restriction message for a connector tool on Claude Enterprise plans is identical whether the limit comes from the organization-wide tool policy, a custom role grant, or both. Members therefore can't tell which layer restricted the tool. To locate the cause, compare the organization-wide policy, set under Organization settings > Connectors, with the role grants the member holds, which are set on the Connectors tab of the role editor.